**My log shows `"unsupported": ["fallbacks"]`. I take it `fallbacks` is banned on message threads for everyone?**

The value says something narrower: your request sets `fallbacks`, and your organization can't use `fallbacks` with threads. It appears in `error.details.unsupported` on a 400 `thread_unsupported_request` error from message threads (Claude API beta, header `message-threads-2026-08-12`). Remove `fallbacks`, or send the full conversation without `thread`.

Other values in that array include `context_management`, which means the request uses context management or compaction that threads don't support, and `cache_control`, which means the request has more than 4 `cache_control` breakpoints. The API can add new values. If your client meets one that it doesn't recognize, it should send the full conversation without `thread`.